Unsharing a Claude chat snapshot and deleting one are logged under the same activity type in the Compliance API feed. The dependable identifier on such a record is `claude_chat_snapshot_id`, because `claude_chat_id` can be absent or set to null. These records carry the type `claude_chat_snapshot_deleted`, and they can be listed on their own:

```
GET /v1/compliance/activities?activity_types[]=claude_chat_snapshot_deleted
```